**Q: Let me check I follow Rocket Money's approach to cancellations. Code does the routine work, and an agent only comes in when something breaks?**

Correct. Under the philosophy Rocket Money calls "third way engineering," Chase Adams, its VP of AI Engineering, said a subscription cancellation should be codified into a procedure a computer runs over and over until it breaks, usually because a website changed. An agent then steps in, figures out where it broke, self-heals the process, and turns it back into code so it can run on autopilot again. Adams told Anthropic that the idea clicked with Agent Skills, because Skills can contain scripts and aren't just markdown files. The team realized it was already working this way and turned the idea into a document the whole team follows.